**So I kept getting "Invalid access token, does not contain scopes" from Zoom's Team Chat API, and I went and added the scope in Marketplace. That should be the whole fix, shouldn't it?**

Not quite. Adding the scope, meaning the permission the app requests, in the Zoom Marketplace is the first of three steps given by the Team Chat OAuth troubleshooting guide in the Zoom plugin, a partner-built plugin in Anthropic's knowledge-work-plugins repository. The second is to make sure the user re-authorizes the app after the scopes change. The third is to confirm that your Team Chat API calls are made with the user token. If the error persists after your Marketplace edit, send the user through authorization again and then look at which token your code attaches to the request.